New entries keep appearing in the saved brewing notes of a craft brewery's assistant, although the QA role that testers use is denied every direct write to that collection.

The role's AWS IAM policy on Claude Platform on AWS denies four actions, which does close all write routes under `/v1/memory_stores`:

- `CreateMemoryStore`: `POST /v1/memory_stores`
- `UpdateMemoryStore`: changes to the store, its memories and version redaction
- `ArchiveMemoryStore`: `POST /v1/memory_stores/{id}/archive`
- `DeleteMemoryStore`: `DELETE /v1/memory_stores/{id}`

An indirect route remains. The QA role also holds `CreateSession` (`POST /v1/sessions`), and a principal with that action can attach a memory store to a session with `read_write` access, which is the default. The agent in that session can then write to the store. The brewery has to weigh `CreateSession` alongside the four denies when deciding what testers may do.